Some callers to a bicycle shop's remote repair-advice page have a camera that fails to turn on. The shop's web developer wants those customers to be heard anyway.

The Session Join Pattern example in the Zoom plugin, a partner-built Claude plugin in Anthropic's knowledge-work-plugins repository, starts media after joining a web Zoom Video SDK session in two separate try/catch blocks. The first calls `stream.startVideo()`, attaches the user's own video and appends the returned element. The second calls `stream.startAudio()`. Because a video error is caught in its own block, audio is still started afterwards.

```javascript
try {
  await stream.startVideo();
  const currentUser = client.getCurrentUserInfo();
  const myVideoElement = await stream.attachVideo(
    currentUser.userId,
    VideoQuality.Video_360P
  );
  document.getElementById('my-video')?.appendChild(myVideoElement);
} catch (error) {
  console.error('Failed to start video:', error);
}

try {
  await stream.startAudio();
} catch (error) {
  console.error('Failed to start audio:', error);
}
```